# Review of a Draft Roster for a Human-Agent Team

A colleague used the roster prompt from Claude Academy's course "Building Effective Human-Agent Teams," which asks an AI to propose jobs and owners for a team with one shared AI agent. This is an excerpt of the edited draft submitted for review:

```text
Job: Customer FAQ updates
Leads: the team
Drafts: agent

Job: Choose the launch date
Leads: agent

North star (final, as the AI wrote it): Launch on time.
```

**Comment 1: the FAQ job is incomplete.** Each job should state who leads, who drafts or prepares, how often it runs, and how the work gets checked. Frequency and checking are missing here. "The team" is also not a valid lead, because the lead is a named person or the agent. This is the gap that one of the course's reflection questions targets when it asks which recurring job has no clear owner today.

**Comment 2: the launch date needs a person.** The prompt tells the AI to leave every decision requiring judgment with a human and to say which decisions those are. Assign this one to a named colleague and label it as a judgment call.

**Comment 3: the north star is not final yet.** The north star is the team's goal. The prompt requests a one-sentence proposal so that a human can correct it, and humans always set it. It deserves the attention, because an agent that knows the goal becomes more proactive and can bring the team useful work toward it.

**Comment 4: one question remains open.** The course also asks who would say yes or no to an agent's unrequested proposal. Please add that name.